Threat models often go stale because teams write them once at design time while the code keeps changing. Michael Moore, Anthropic's Cybersecurity Lead, recommends in "Seven security projects for defenders to start now" (December 18, 2026) storing one in every repository and revising it within the pull request that changes what it describes. An agent can spot uncovered entry points, data flows, dependencies, or trust boundaries and propose a revision that the author approves. Teams with no threat model at all can get a first draft to review from the Claude Security plugin, which is in beta.